**Can a Claude Code mod take over the entire terminal?**

*I'm building a dashboard and a sidebar is too cramped. Can my pane fill the screen and receive keystrokes?*

Pass `placement: 'full'` to `$.ui.open`. In fullscreen rendering, which the user turns on with `/tui fullscreen` at the Claude Code prompt, this asks for the whole terminal together with keyboard focus.

```javascript
await $.ui.open({ id: 'dashboard', placement: 'full' })
```

Two conditions apply to the `'full'` value. Claude Code must be v2.1.334 or later. The call must also be a response to something the user did: a command they ran, a prompt they sent, or a button they pressed. A slash command registered by your mod is a natural place for it, while a timer firing on its own doesn't meet the requirement.